The prompt lever's failure to produce a win was caught cleanly in round 3 of one measured Claude cost search. What caught it was a falsifier, a pre-stated outcome that marks a lever as dead. A round earlier, the optimizer had admitted that its two cells came in slightly under their predicted ranges and had re-centered. That habit of checking outcomes against intervals after every round, then shifting and widening the next ones after misses, makes each round correct the optimizer's own predictions.